**I'm tired of re-enabling iOS services one simulator at a time. Is there a global switch in the Claude desktop app?**

There is. Open **Settings > Code** or **Settings > Claude Code**, whichever your desktop app shows, and turn off the **Save simulator memory** toggle. That turns on every iOS service in all simulators.

The services are off in the first place because Claude Code Desktop can disable unused ones, such as iCloud and push notifications, to save memory when it boots an iPhone or iPad simulator. That feature requires Claude Desktop v19.28495.0 or later, and the iOS Simulator pane it belongs to is in public beta on macOS.